**Q: So I edited my widget's HTML, closed the Desktop window, opened it again, and I'm still looking at the old version. Is it being cached somewhere?**

Yes, that guess is correct. The `build-mcp-app` skill in the `mcp-server-dev` plugin (anthropics/claude-plugins-official) notes that Desktop caches UI resources, meaning the HTML that an MCP app tool points to with `_meta.ui.resourceUri`. Because of that cache, edited widget HTML may not appear after a change. Closing the window is not enough. Fully quit the app with ⌘Q and relaunch it to pick up the edited HTML.